Hana maintains an open-source library and has put several environment variables in the repository's Claude Code configuration. A contributor notices that some seem active the moment Claude Code starts, before the trust dialog is answered, while others wait. He files it as a bug.

This is the intended timing of the `env` setting. Values in project settings (`.claude/settings.json`) and local settings (`.claude/settings.local.json`) normally apply after the workspace is trusted. Claude Code makes an exception for variables it classifies as safe, such as model selection, timeouts and limits, and feature toggles. It applies those at startup from every settings file: user, project, local, and managed.

The exception has a limit. Variables that project and local settings can't set, such as `CLAUDE_CODE_USER_DIALOG_TIMEOUT_MS`, stay excluded from those two files, so Hana's contributors set them in their shell or user settings, or an organization sets them in managed settings.